**If someone behaves badly in the claude-tag-plugins project, or I spot a vulnerability, where should I take it?**

Those are handled separately. On conduct, the anthropics/claude-tag-plugins project follows the Contributor Covenant Code of Conduct, and its CONTRIBUTING.md names opensource@anthropic.com as the enforcement contact, so a report about someone's behavior goes to that address. For security issues, CONTRIBUTING.md has a separate heading, "Reporting Security Issues", which sends you to the repository's SECURITY.md file. Read that file before reporting a vulnerability in one of the plugins.